**Multi-index (hybrid) RAG pipeline**

A multi-index RAG (retrieval-augmented generation) pipeline, as taught in the Claude Academy course on Claude with Google Cloud's Vertex AI, joins two retrieval methods into one unified search pipeline. The first is semantic search, built on vector embeddings. The second is lexical search, built on BM25. Running them together pairs semantic understanding with exact keyword matching. The combined pipeline returns more accurate results, and its retrieval is more robust than either method alone across a wider range of query types. It is also called a hybrid approach.